A site reliability engineer has spent months querying traces in Honeycomb and reaches for `COUNT` out of habit. Today she is looking at a dataset of OpenTelemetry metrics for the first time and asks whether her usual operations carry over.

Several of them do not. The `metrics-queries` skill in the Honeycomb plugin, listed in the Claude plugin marketplace, covers querying OpenTelemetry metrics datasets in Honeycomb. According to that skill, the rules for these datasets differ from the rules for trace/event datasets. On metrics datasets it names five things as forbidden:

- bare `COUNT`
- `RATE_SUM`
- `RATE_AVG`
- `RATE_MAX`
- `CONCURRENCY`

Her first step is therefore to check which kind of dataset she is querying. When it holds OpenTelemetry metrics, a query copied from her trace work needs rewriting if it relies on any of those five.